Code that reads a streamed Messages API response may meet more than Claude's text and its tool calls, which have the block type `tool_use`. As of September 2026, current Claude models could also include a third kind of content block, the thinking block. The tool-call streaming example from Claude Academy, written in Python for Claude Sonnet 5 (`claude-sonnet-5`), leaves these blocks unhandled. Newer models may not produce the same results as that example.